Halfway through a long Slack thread about late shipments, warehouse supervisor Ingrid asked her admin to give Claude access to the inventory system. The admin says it's done, yet Claude has posted nothing about it. Ingrid keeps waiting for a confirmation.

None is coming. In Claude Tag, Claude working inside a team's Slack channels, a connector is what extends a session's reach into an organization's own systems. Connectors are enforced on each request, so one that an admin adds mid-thread already works in the running thread. Claude doesn't announce a new connector in an existing thread, though.

To use it there, Ingrid asks Claude to use the service by name. She replies in the thread, names the inventory system, and asks Claude to check stock for the delayed orders.